**One code path omits effort, another spells it out**

Two services may continue the same Claude API conversation on the same model, one leaving effort unset and the other stating it in every request. As long as the stated value is the model's default, moving between them causes no prompt cache loss on account of effort, since an omitted field and an explicit default count as the same setting. A developer who prefers visible configuration can therefore write the default into `output_config.effort` for free.